**Gibberish in the window after a big copy**

A database administrator keeps his sessions in GNU screen. In Claude Code's fullscreen rendering, a research preview, short selections copy without trouble. When he selects a long migration script, a block of meaningless letters and digits spills into the window and the text is not copied.

That block is base64 text, and it points to an older Claude Code version. Before v2.1.219, copying a selection longer than roughly 570 characters made GNU screen print base64 into the window instead. From v2.1.219 on, Claude Code inside GNU screen copies long selections to the clipboard too. Updating to v2.1.219 or later removes the problem, so he no longer has to copy the script in small pieces.